**Q:** While vetting an Agent Skill, I cleared its file reading as harmless and cleared its network tool as harmless. My manager sent it back anyway. What did I miss?

**A:** Possibly the combination. The enterprise review checklist asks you to identify the tools and commands that the Skill instructs Claude to run, by listing all bash commands, file operations, and tool references. It then asks you to consider the combined risk when a Skill uses file-read tools and network tools together. Judging each one alone skips that step. Put the full list in one place, note that this Skill has both kinds of tool, and assess what the pair allows before you approve deployment.